Qodo Skills, the plugin that connects Claude Code to the Qodo platform, supports four services: GitHub, GitLab, Bitbucket, and Azure DevOps. The plugin fetches and enforces repository-specific coding rules before a commit, and it resolves Qodo review issues on pull requests from the terminal. Its listing in the claude.com marketplace names these four as supported.